Before treating a timed upload as part of a data-handling design, read File expiration at `https://platform.claude.com/docs/en/build-with-claude/files.md`. The reason for that step is a limit on what the timer promises: a Claude Files API file reaching its expiry time is no guarantee of deletion. The caution applies to the lifetime that Go programs set during `client.Files.Upload`, from 3,600 to 7,776,000 seconds, through the Claude API Go SDK field `ExpiresInSeconds` (SDK 1.65.0 or newer, no beta header).